**When the Zoom GraphQL API is the recommended choice**

The Zoom GraphQL API, a beta single-endpoint alternative to Zoom's REST API, is recommended in five situations by the GraphQL reference of the partner-built Zoom plugin for Claude. They are fetching specific fields from complex nested data, making multiple related queries in one request, building mobile apps where bandwidth matters, working with interconnected user, meeting and webinar data, and prototyping and exploring the API.